Tomás administers software for a group of architecture firms. His manager asks for an overview of the sessions that staff ran in Claude apps on their own machines while logged in with their work accounts. He has no session identifiers yet, only a key for Anthropic's Compliance API.

The call he needs is the one that lists local sessions:

```
GET /v1/compliance/apps/sessions/local
```

A local session, in this API, is one that a user ran on their own computer in a Claude app while signed in with their organization account. The path takes no session identifier, which suits someone starting from nothing. Its scope follows the key: the endpoint lists local sessions across the organizations that the key may read. If Tomás's key may read several organizations, one endpoint covers all of them.